`is_error: true` marks the tool result that the Anthropic Go SDK tool runner builds when a tool's handler returns an error. The conversion is automatic: the error message becomes the result and is sent back to Claude, which gives it the chance to recover or try a different approach. In this handler, an empty city produces an error result reading "city is required":

```go
func handler(ctx context.Context, input MyInput) (anthropic.BetaToolResultBlockParamContentUnion, error) {
	if input.City == "" {
		return anthropic.BetaToolResultBlockParamContentUnion{}, errors.New("city is required")
	}
	// ...
}
```